**Briefing: the DoubleVerify plugin in the Claude marketplace**

*Status and purpose.* DoubleVerify (abbreviated DV) has a plugin listed in the Claude marketplace, and the listing marks it as Beta. The listing describes it as the "single plugin for all DoubleVerify agentic capabilities" and says that it connects users to four things: DV campaign performance data, insights, recommendations and workflows.

*Contents.* The plugin bundles one connector and three skills. The connector is named Dv and connects to mcp.doubleverify.com. The skills, each of which carries a description of when it is meant to be used, are:

- dv-feedback
- dv-program-context
- dv-reporting

*The loading rule.* One of the three skills comes with an explicit ordering requirement. The description of dv-reporting opens with the words "MUST be loaded before calling any DV MCP tool," where MCP stands for Model Context Protocol. It calls the skill "the required entry point for all DV Pinnacle data access on this surface," and it adds that if DV MCP tools are present in the session, this skill is to be loaded first. The trigger is therefore the presence of those tools, and the requirement covers any DV MCP tool, not a chosen subset.

*Summary of the arrangement.* Anyone reviewing the Beta plugin has four named components to account for: the Dv connector with its endpoint at mcp.doubleverify.com, and the three skills whose names begin with "dv-". Among them, dv-reporting is the one whose instructions place it ahead of every DV tool call.